**Finding out why a workload was denied**

A developer whose AWS workload cannot federate to the Claude API wants the reason for the denial, and the API response may offer little help. A failed Workload Identity Federation exchange can come back as an opaque `401` `authentication_error` whose message reads `Authentication failed`. For the actual deny reason, open `https://platform.claude.com/keys/workload-identity?tab=history`, which is the Claude Console's authentication history page.